**What do I put in `source` for the Claude Platform Terraform provider?**

*I can't remember the registry address. Also, is it only for agents, or for org settings too?*

The Terraform Registry source address is:

```
anthropics/anthropic
```

The provider launched in beta on December 3, 2026, to let you manage Claude Platform resources as code, and it covered both groups you mention. On the organization side it managed resources such as workspaces, service accounts, Workload Identity Federation issuers, and federation rules. For Claude Managed Agents it managed resources such as agents, environments, vaults, and skills. Coverage on cloud platforms differed: many of these resources on Claude Platform on AWS and Claude Models on Google Cloud (Anthropic managed), and agents, memory stores, and memories on Claude Managed Agents on Amazon Bedrock.